Claude Sonnet 5 and Claude Opus 4.8 each have a limitation that matters for a `fallbacks` list in server-side fallback, a Claude API beta. Claude Sonnet 5 doesn't support `system` messages. It therefore can't be listed on a request that uses mid-conversation changes, or on one that uses per-message effort, which is itself a `system` message. Claude Opus 4.8 ignores per-message effort, and no error is returned.